Amazon Bedrock's pay-as-you-go pricing model optimizes Praxis AI's token costs as usage grows and reduces the overhead of managing infrastructure, according to Anthropic's case study. Praxis uses Bedrock to access Claude for its professor digital twins, which are virtual teaching assistants. CEO David James Clarke IV said the resulting agility allowed the engineering team to focus on application-level innovation, releasing multi-agent workflows, real-time conversational voice, proactive trigger APIs and data insight dashboards.